**System prompt responsiveness in Claude Opus 4.5 and Claude Opus 4.6**

Claude Opus 4.5 and Claude Opus 4.6 respond more strongly to the system prompt than previous models did. As a result, a prompt designed to reduce undertriggering (using a tool or skill too rarely) might now cause overtriggering (using it too often). Softening aggressive language fixes this. A line such as "CRITICAL: You MUST use this tool when..." can become the more normal "Use this tool when...".